**Why bubblewrap on your PATH isn't enough for Claude Science**

Starting with version 0.1.71, the retired Claude Science desktop app on Linux ignores PATH when it looks for its sandbox tools, bubblewrap and socat. Only system folders or a copy you've approved count. If bubblewrap is missing from those folders, `claude-science serve` stops with `Sandbox unavailable:` and either `bwrap not found in` a list of folders or `bwrap was found on PATH at` a path. Administrators can install both tools, for example on Fedora or RHEL:

```bash
sudo dnf install -y curl bubblewrap socat
```

Users without that access approve their own copy with the `claude-science sandbox approve` command shown in the error.